**Lab exercise: inspecting the `id` of a Claude API message in Java**

This exercise uses the Anthropic Java SDK. It assumes `client` is an `AnthropicClient` and `params` is a built `MessageCreateParams`.

*Step 1: get the raw value.* A response property has a method whose name starts with an underscore. It returns the property's raw JSON as a `com.anthropic.core.JsonField`.

```java
JsonField<String> id = client.messages().create(params)._id();
```

*Step 2: sort the value into one of three cases.*

```java
if (id.isMissing()) {
    // absent from the JSON response
} else if (id.isNull()) {
    // present, set to literal null
} else {
    Optional<String> jsonString = id.asString();
    Optional<MyClass> myObject = id.asUnknown().map(value -> value.convert(MyClass.class));
}
```

`asString()` checks whether the value arrived as a string, and `asNumber()` and `asBoolean()` are among the other methods of the same family. The last line covers a value that isn't the documented type: it attempts to deserialize it into `MyClass`, a class you write yourself, and gives back an `Optional<MyClass>`.

*Step 3: predict the behavior.* Suppose the API sent `id` in an unexpected type. Would `create(params)` have failed? With default settings it would not. The SDK raises `AnthropicInvalidDataException` only when your code directly accesses the property that doesn't match.

*Step 4: move the check forward.* Chain `validate()` onto the call to confirm upfront that the whole response is well-typed. The result can still be assigned to a `Message`.

```java
Message message = client.messages().create(params).validate();
```

*Step 5: ask for the check through request options instead.* Import `com.anthropic.core.RequestOptions` and supply it as the second argument of `create()`.

```java
Message message = client
    .messages()
    .create(params, RequestOptions.builder()
        .responseValidation(true)
        .build());
```